`items.auto_raise.spend_limit_increase_request_id` is a read-only string in `anthropic_beta_effective_spend_limits`, the data source of the public beta Anthropic Terraform provider that reports members' effective spend limits. It holds the tagged ID, in the form `slir_...`, of the spend-limit increase request whose automatic approval set the limit reported in that row.

```hcl
data "anthropic_beta_effective_spend_limits" "all" {}

output "request_ids" {
  value = [for row in data.anthropic_beta_effective_spend_limits.all.items : row.auto_raise.spend_limit_increase_request_id if row.auto_raise != null]
}
```